**Losing less telemetry when an agent process is killed**

Killing a Claude Agent SDK application before the Claude Code CLI has shut down costs you any OpenTelemetry data that had not yet been exported. The remedy is to export more often, by lowering the export intervals (`OTEL_METRIC_EXPORT_INTERVAL`, `OTEL_LOGS_EXPORT_INTERVAL` and `OTEL_TRACES_EXPORT_INTERVAL`). The same change reduces a related risk, the data dropped when the short flush timeout expires during a normal exit. In the kill case, the lost data is whatever was sitting in the CLI's batch buffer at that moment.